A consultant is about to run Claude Code in front of a client and wants short, plainly formatted answers for this run only, without changing the project's shared files.

Appending the system prompt does that. The extra instructions are passed as a CLI flag at session start and apply only to that invocation, so later runs are unaffected. They are never compacted, which means they remain even when Claude Code compacts a long conversation.

Anthropic's June 18, 2026 article on steering Claude Code rates the context cost as moderate, because the appended text is cached after the first request in a session. It recommends the method for tone, response length and formatting preferences. A significant role change, such as code assistant to general assistant, belongs in an output style, which overwrites the default system prompt.